**Q: I opened the `zoom-oauth` skill in the Zoom plugin and there are a lot of linked files. How is it laid out?**

The `zoom-oauth` skill, part of the partner-built Zoom plugin in Anthropic's knowledge-work-plugins repository, keeps its supporting documents under `oauth/` in four folders. `concepts/` explains core OAuth ideas, such as which flow to use and how tokens expire. `examples/` holds complete working code. `troubleshooting/` has problem-solving guides for errors, redirect URIs, tokens and scopes. `references/` is for lookup: `oauth-errors.md` is the complete error code reference, while `classic-scopes.md` and `granular-scopes.md` cover Zoom's two scope types. `SKILL.md` sits at the top of `oauth/` as the overview and navigation guide, and it includes reading lists by use case that link into those four folders.